Oluwaseun's tutoring marketplace has its own backend for booking lessons. He wants an agent to trigger a rebooking there, and to write every parent update in the company's fixed template and tone.

Anthropic's launch-your-agent interview guide separates these two needs. Triggering something in a founder's own product or backend maps to a custom tool in Claude Managed Agents. The tool is defined with an `input_schema`, the founder's side executes it, and their app returns a `user.custom_tool_result`. His booking code therefore does the actual work and reports the result back.

A repeatable house format or procedure, such as a report template, triage checklist or brand voice, maps to a custom skill for the agent. If the skill is small, it is authored immediately. Otherwise its outline goes into NEXT-DIRECTIONS, the numbered plan of later versions that the launch-your-agent skill keeps.